`unwrap()`, under `client.beta.webhooks` in the Python SDK, is the first call that the example webhook handler for self-hosted Claude Managed Agents workers (beta) makes. It receives the decoded request body plus the headers and sits inside a `try` block. If it raises `standardwebhooks.WebhookVerificationError`, the handler replies 401 and no work begins. The `standardwebhooks` module is installed by the `anthropic[webhooks]` extra, and the host needs `ANTHROPIC_WEBHOOK_SIGNING_KEY` exported.

```python
import standardwebhooks  # installed by the anthropic[webhooks] extra

async def handle(raw: bytes, headers: dict[str, str]) -> tuple[dict[str, str], int]:
    try:
        event = client.beta.webhooks.unwrap(raw.decode(), headers=headers)
    except standardwebhooks.WebhookVerificationError:
        return {"error": "signature verification failed"}, 401
```